A newsletter, waitlist, resource, course or campaign can each use a dedicated page for collecting email signups. Drafting one, with its copy and layout plus a thank-you page and measurement, is what email-signup-landing-pages does. This skill ships as one of 16 in the Claude marketplace plugin Email List Growth - Automations.app.